Luis manages stock for a chain of bike shops. In his Pigment workspace, a table of figures by store has no total line, and the row for unit price adds the prices together when he wants their average.

The Pigment plugin in the Claude marketplace includes a skill for this kind of problem: aggregating-view-data. It is labeled an execution skill. Its listed uses include two that match Luis's situation. The first is when a Pigment View needs totals or subtotals. The second is when a value must roll up with something other than Sum, with average, min, max, count and last given as the alternatives.

His store table falls under the first case, and his unit price row, which needs an average, falls under the second.